Meridian Connector for Xero, a plugin in the Claude marketplace, works across the Xero clients that a firm has authorized, according to its listing. It relies on reusable checklists and client-specific context to do so. The listing adds that progress and client-specific instructions stay available, so the accounting team can review them and reuse them on the next run.